A novelist's editing tool splits a 250,000-word trilogy draft into chunks and stitches the notes together, because the whole text will not fit in one request to Claude Opus 4.5. The limit is the context window, the amount of text the model can work with at once. Claude Opus 4.5 has 200K tokens, roughly 150k words, and its maximum output is 64K tokens.

Every model in the current lineup is larger on both counts. Claude Fable 5.2, Claude Opus 5.6, Claude Sonnet 5.6 and Claude Haiku 5.5 each offer 1M tokens of context, roughly 555k words on the current tokenizer, and 128K tokens of output on the synchronous Messages API. Moving to Claude Opus 5.6, the recommended replacement for the deprecated Claude Opus 4.5, gives the draft room in a single request.